**Sealed Safety Data before the bucket selection takes effect**

Sealed Safety Data (encrypted prompts, responses and model reasoning) might go to Anthropic-managed storage until a workspace's bucket selection takes effect under Enterprise Frontier Safeguards (beta, Claude Platform). That holds for new workspaces and for organizations with a Legacy Zero Data Retention (ZDR) arrangement. Send only test requests with no sensitive data until 10 minutes after the first new object arrives under `slab/` or `safeguards-data/slab/` in your bucket. One case is exempt: for an existing **Legacy ZDR** workspace getting its first bucket, Anthropic retains no more data during that period than on Legacy ZDR.